**Q: On Windows, I've had Claude Code's Remove worktree choice at `/exit` leave the folder behind when a server it started was still running. Was that ever addressed?**

Yes. Claude Code 2.1.286 (September 30, 2026) changed the order of steps. The Remove worktree option of `/exit` was changed to run after Claude Code stopped the servers and shells it had started in that worktree. On Windows, those running servers and shells could keep the folder from being deleted, which matches what you saw.

The change covers the servers and shells that Claude Code itself started there. To see whether you have it, run `claude --version` and check for 2.1.286 or later.